**Q: Total beginner here. I'd like my Claude agent to hold on to what it learns. Is there a tutorial for that, or do people just paste old chats back into the prompt?**

There is a tutorial, and it uses features made for this purpose. Look for "Memory & context management with Claude" in the Claude Cookbook at platform.claude.com/cookbook. Alex Notov wrote it, it's dated May 2025, and it's filed under Tools and Agent Patterns. The recipe shows how to build AI agents with persistent memory, meaning memory that lasts, and it relies on two Claude capabilities to do it: the memory tool and context editing. Those two names are the terms to search for as you read further.